**The `cwd` option in the Claude Agent SDK**

`cwd` chooses the directory where a Claude Agent SDK session runs, and it has the same name in TypeScript and Python. When you omit it, the session uses your process's working directory. Moving to another directory means starting another session with that directory as its `cwd`.

```typescript
import { query } from "@anthropic-ai/claude-agent-sdk";

for await (const message of query({
  prompt: "Summarize the open TODOs in this repo",
  options: { cwd: "/path/to/repo" },
})) {
  if (message.type === "result" && message.subtype === "success" && !message.is_error) {
    console.log(message.result);
  }
}
```